Downstream code gets one consistent shape for Zoom Phone call history rows when every row is mapped to the same three keys:

```javascript
(row) => ({
  callHistoryUuid: row.call_history_uuid || row.id,
  callId: row.call_id,
  raw: row,
})
```

The identifier under `callHistoryUuid` comes from `call_history_uuid` with `id` as the fallback, the call's ID under `callId` comes from `call_id`, and the full original row stays reachable through `raw`. This mapping is what `getCallHistory` applies in the Phone API Service Pattern example, part of the Zoom plugin in Anthropic's knowledge-work-plugins repository.